Before a Claude Enterprise organization turns on SCIM directory sync, one role should already be held by the person meant to have it. No Identity Provider group mapping can hand out that role, so placing someone in a mapped group will not grant it. A manual transfer in Organization settings > Members is the only way to move it to another person. The role in question is Primary Owner.